**The rule for a message that ends scripts**

A message that ends scripts is a specific case in Claude Managed Agents (beta) with async tools. On the primary thread, it follows one stop only: an `exhausted` error (a `session.error` with `retry_status` type `exhausted`) from outside a model request, after which new calls can still run. On a subagent's thread, it follows any stop but the budget. Three conditions apply. The message must come before the thread goes idle. A script that waits only on you stays open. The rule doesn't cover an error that comes as a thread starts to run again.